**Q: Replayed thinking block on the Claude API: which is checked first, the history or the model?**

The model. When a `thinking` block comes back in a request, the API runs two checks in a fixed order:

1. **Model check.** Does the model now reading the block read blocks from the model that produced it?
2. **Prefix check.** Is the conversation before the block unchanged?

The API asks the second question only after the first. Both draw on the block's `signature`, which records the producing model alongside the conversation record and the previous thinking block. Keep the two apart when debugging a harness that both switches models and rewrites history: editing earlier content is a matter for the prefix check, while changing the request's `model` is a matter for the model check.